**Q: We're a Claude Console organization with no parent org. The usual fix for Compliance API 403s is "create a Compliance Access Key." Can we? If not, what can we use?**

You can't create one. A Claude Console organization without a parent organization is called a standalone organization, and it cannot create a Compliance Access Key. Any fix that depends on that key type does not apply to you.

You can query the Activity Feed (`GET /v1/compliance/activities`) using a Console Admin API key (`sk-ant-admin01-...`). Timing matters: the key must have been created while the Compliance API was enabled. A key created while it was not enabled lacks the `read:compliance_activities` scope, so create a new one once the API is enabled.